The install checklist for a port authority's berth-scheduling agent puts "deploy the chart" at step three and "add the relay's key" at step four. For self-hosted Claude Managed Agents on Kubernetes, those steps must swap: a new server pod doesn't start while the Secret lacks the gateway key.

The key goes in the `cma-server-upstream` Secret before `helm install` or `helm upgrade`. With `earlierNames: true` in the server values file, the Secret has another name. Store the key under the name that `env` gives in the settings:

```yaml
inference:
  credentials:
    supplier: env
    env: { var: LLM_GATEWAY_KEY }
```

Here the entry is `LLM_GATEWAY_KEY`, and the server chart passes that variable to the servers. The name takes capital letters, digits, and underscores. The chart refuses a name that it or the server uses for something else, such as `HTTPS_PROXY`.